File edits, shell commands and other tool effects in a Claude Managed Agents session may be impossible to undo. If an operator on your team has to look at a tool's calls before they happen, server-side evaluation will not give you that. Under the `auto` permission policy, calls that the server judges safe go ahead with nobody watching. The policy that puts a person in front of a tool's calls is `always_ask`, which pauses the call for your approval. Set it on each specific tool that needs review.